**Ask Claude** was added to the Admin Console in Claude for Government release 2026.12.07.1. Administrators could use it to put questions to Claude about settings, members, usage, and credits. They could also have Claude draft a support case there.